**The spawn, status, collect, kill path**

Spawn, status, collect, kill is the lifecycle that the async subagents pattern demonstrates in the Claude Cookbook recipe "Async multi-agent orchestration" (June 2026, Anthropic Python SDK). In the recipe's sample run, with `MODEL = "claude-opus-4-8"`, the lead agent walked this path with six tool calls. It called `create_subagents` once and got back `spawned: helper1, helper2, helper3`, called `get_status` once, called `wait_for_message` three times to collect the helpers' reports, and ended with a single `kill_subagents` call.